What goes in the `aud` claim of the JWT that a back end sends to authenticate its app for signing in with Claude (beta)? The identity provider has to issue this token, called a client assertion, with one exact value. You find it by saving the signed-JWT settings on the app's **Client authentication** tab in the Claude Console, which then displays it as the **Expected audience**.